A ski resort's snow-report bot is tested with a one-line curl call, and its developer fills the auth header by running a credential command inline. Every attempt returns nothing at all.

He signed in through the `ant` CLI, Anthropic's command-line tool for the Claude API, so his credential is an OAuth token. The header has to receive that bare token, and the `--access-token` flag is what prints it:

```sh
curl https://api.anthropic.com/v1/messages \
  -H "Authorization: Bearer $(ant auth print-credentials --access-token)" \
  -H "anthropic-version: 2026-10-21" \
  -H "content-type: application/json" \
  -d '{"model": "claude-opus-5-6", "max_tokens": 1024, "messages": [{"role": "user", "content": "Hello"}]}'
```

His version had dropped the flag. Called with no flags, `ant auth print-credentials` prints the entire credentials JSON, and the shell pastes all of it after `Bearer`. A request built that way ends in an empty response or an HTTP/2 protocol error.